A Zoom App panel that shows up blank, or that refuses to load at all, has a recommended first suspect. The Zoom Apps SDK preflight runbook in the partner-built Zoom plugin for Claude says to begin by asking whether the exact dev and prod domains used by the app have been whitelisted. This step, the second in the runbook, carries the heading "Confirm Domain Allowlist".